Remote Control in Claude Code follows the same data flow as local Claude Code, because all execution in a Remote Control session happens on your own machine. One addition applies while the session is connected: Anthropic also stores the session transcript on its servers so that the conversation stays in sync across your devices. The work runs locally, but the transcript of a connected session does not stay only on your computer.